The file tools that a Claude Managed Agents agent uses on its sandbox filesystem can also read and write documents that persist across sessions. Those documents sit in a directory mounted when the session attaches a workspace-scoped collection of text optimized for Claude, known as a memory store (beta). Enable the agent toolset during agent creation, because these reads and writes depend on it. On Amazon Bedrock, service-run memory tools take the place of the directory, and a self-hosted sandbox holds a synchronized copy, not a live mount.